A Zoom App backend looking for the user's identity finds the Zoom user ID under `uid`, and the meeting ID under `mid` when the user is in a meeting. Three more values accompany them: the app's own client ID in `aud`, the issuer `marketplace.zoom.us` in `iss`, and a timestamp in `ts`. The Zoom Apps architecture reference of the partner-built Zoom plugin, in Anthropic's knowledge-work-plugins GitHub repository, lists these as the decrypted contents of the HTTP header `X-Zoom-App-Context`.